Zero Data Retention (ZDR) doesn't follow every kind of Claude workload into a workspace with customer-owned storage. For a batch, Anthropic keeps the prompts and responses for up to 29 days, outside the organization's bucket. For an agent session, Anthropic stores the session data, prompts and responses included. These are the limits on the Batch API and Claude Managed Agents under the Enterprise Frontier Safeguards (EFS) beta. Availability is also partial, since certain organizations can't run batches in an EFS workspace and only some EFS workspaces can run sessions.